Three organization owners have written to Tomás this week, each saying that their setup in Claude for Government shows **Waiting on your tenant admin**. Tomás is that tenant administrator, and he has been asking each owner for screenshots to work out what they need from him.

Screenshots aren't necessary. Each owner sees a Readiness checklist for their own organization, listing what it still needs before members can use Claude. Tomás has the **tenant Readiness page**, which shows every organization's checklist in one place, and he can clear the steps that wait on him from there. Such steps include **Raise the organization's spend cap**, since only a tenant administrator can change caps. Some checks are beyond his reach: Anthropic is the one who clears **Activate the organization**, and only Anthropic can add credits.